The revoked-CA case of a Claude Enterprise MCP tunnel has no separate procedure. You run the usual certificate authority (CA) replacement for whatever you supplied at deployment, with these changes:

- Deploy a new connect token first if a connect token leaked.
- Leave out the revocation of the old CA.
- Keep the setup token cleanup where the procedure uses a setup token: an Owner revokes it, and on Helm the `tunnel-setup` Secret gets deleted.